**`response.stop_reason` and `len(response.content)` after a Skills call**

`response.stop_reason` and `len(response.content)` give a quick view of the response to a Claude Messages API request that used an Agent Skill. The first is the response's stop reason, and the second counts its content blocks. In the Python SDK, with `response` returned by `client.messages.create`, one line prints both:

```python
print(f"stop_reason={response.stop_reason}, blocks={len(response.content)}")
```

Retrieving the generated document is separate work, done by extracting the file ID and downloading with the Files API.